A catering company's developer wants one signing-authority command that behaves the same on any Linux box, rather than editing system OpenSSL settings before connecting the menu MCP server to Claude.

The manual Docker Compose flow for MCP tunnels on Claude Platform (research preview) provides it. It needs `openssl` 1.1.1 or later. Create the directories, then a self-signed RSA 2048 certificate authority (CA) valid for 3650 days:

```bash
mkdir -p mcp-tunnel/{data,config}
cd mcp-tunnel
openssl req -x509 -newkey rsa:2048 -nodes \
  -keyout data/ca.key -out data/ca.crt \
  -days 3650 -subj "/CN=mcp-tunnel-ca" \
  -addext "basicConstraints=critical,CA:TRUE" \
  -addext "keyUsage=critical,keyCertSign,cRLSign" \
  -addext "subjectKeyIdentifier=hash"
```

The three `-addext` options state the extensions explicitly, so the CA satisfies the tunnel's certificate requirements regardless of the defaults in the distro's `openssl.cnf`. The command leaves the private key in `data/ca.key` and the certificate in `data/ca.crt`.